At an investment firm, an identity administrator issued a separate gateway token to each of the analysts on one desk and wrote it onto their accounts. Now she is uploading the Claude Office add-in in the Microsoft 365 Admin Center and wonders whether to give it to the whole company.

The claude-for-msft-365-install setup wizard treats this Users screen as a real decision, and the answer turns on per-user extension attributes. These are config values, written with one `az rest PATCH` per user, that the add-in reads before falling back to the manifest.

- If nothing varies per user and all config sits in the manifest, **Entire organization** is fine.
- If per-user attributes were written, assign the add-in to **Specific users/groups** matching exactly the users who were PATCHed.

Her case is the second. Anyone outside the PATCHed set would open the add-in with no config, so she assigns it to those analysts only.